# Why the Recipient Matters: Declaratory-Judgment Risk in the ip-legal Plugin

A cease-and-desist (C&D) letter exposes its sender to risk. The `cease-desist` skill in the `ip-legal` plugin of Anthropic's `claude-for-legal` repository states that every C&D assertion carries declaratory-judgment (DJ), fee-shifting and bad-faith exposure, and that this exposure is calibrated to who the recipient is. The DJ concern is that the recipient may treat the letter as an invitation to file suit itself, in a forum of its own choosing.

For this reason Step 5.5 of the skill's send mode makes counterparty diligence a required precondition. It applies to every letter, including those where the counterparty does not look big. Drafting waits until the user has seen the findings and confirmed that they still want to proceed.

Several of the checks feed the DJ question. One is the counterparty's IP portfolio: according to the skill, a party holding registered marks, patents or copyrights in adjacent classes is more likely to understand the posture, to counter-assert and to file a DJ action. A quick USPTO TESS / TSDR search on the accused entity and its affiliates tests for this. Another is litigation history, gathered in a quick pass through PACER / Court Listener for earlier IP cases as plaintiff or defendant, because a repeat litigant or DJ-happy opponent changes the calculus. Prior C&D campaigns in the industry are flagged too. The skill also looks for known outside IP counsel and counts "no counsel on file" as a data point.

These findings, together with size and forum, produce a DJ-plaintiff risk rating of high, medium or low, supported by a one-sentence reason. A separate item, relationship risk, asks whether the sender is the counterparty's customer, shares investors with it, or regards it as a potential acquirer or partner.